The solo marketer at a small edtech company has just received an analysis of two rivals and is unsure what to do with it. Sales wants something usable, and her copy needs work too.

The competitive-brief skill in Anthropic's marketing plugin anticipates this moment. After delivering a brief, it has Claude ask which of four follow-ups the user wants:

"Would you like me to:
- Create a battlecard for your sales team based on this analysis?
- Draft messaging that exploits the positioning gaps identified?
- Dive deeper into any specific competitor?
- Set up a competitive monitoring plan?"

A battlecard is a one-page competitor reference for sales and marketing teams, so the first offer answers the request from sales. The second addresses her copy, building on gaps the brief found. The remaining two cover closer study of one rival and ongoing monitoring of competitors.